Marcus is a developer at a logistics company on the Enterprise plan. A freelancer friend on the Pro plan told him she had saved a key in her Claude Code cloud environment in a way that Claude could use but not see, and he wants to know whether his company can do the same and who would set it up.

The feature is network secrets, which store an API key or token on a Claude Code cloud environment so that Claude can use it without seeing it. Anthropic says network secrets are generally available on the Pro, Max, Ultra and Team plans in Anthropic-hosted Claude Code cloud environments, which covers his friend's plan. On the Enterprise plan, Owners can add network secrets, so Marcus can ask an Owner at his company to add the key.